How does a knitting-pattern resizer know the moment Claude stops working out stitch counts and begins the pattern itself? Its author currently guesses by searching incoming text for the words "Cast on", which fails on unusual patterns.

The Claude API TypeScript SDK signals the boundary directly. A streamed reply is made of content blocks, and a `content_block_start` event fires as each one opens. Its `event.content_block.type` says whether the block holds `"thinking"` or answer `"text"`:

```typescript
for await (const event of stream) {
  if (event.type === "content_block_start") {
    switch (event.content_block.type) {
      case "thinking":
        console.log("\n[Thinking...]");
        break;
      case "text":
        console.log("\n[Response:]");
        break;
    }
  }
}
```

The `stream` variable is the result of `client.messages.stream(...)`. In this handler the start events serve as markers, while the content itself is read from the `content_block_delta` events that follow, as `thinking_delta` or `text_delta`.